**Q: Doesn't the data speak for itself? I figured I'd hand Claude the spreadsheet, say "make charts," and skip the explanation.**

The spreadsheet holds the numbers, but two other pieces of context are worth giving Claude in the Claude app. One is your audience: board members, funders or staff. Who will see the visualizations shapes how complex they should be and what they emphasize. The other is your key questions, namely what decisions the visualizations will inform and what patterns you want surfaced. For example, you could tell Claude that the charts are for a board meeting, that the board wants to see which programs perform best, and that it wants to know where results are improving quarter over quarter.